# The hook lifecycle in Claude Code

A hook is a user-defined action, usually a shell command, that Claude Code runs at a set point in its lifecycle. Those points are called hook events. Each time an event fires, Claude Code starts every hook that matches it, and the matching hooks run in parallel.

## The outer frame: the session

`SessionStart` fires when a session begins and also when one resumes. `SessionEnd` fires when the session terminates. A third event, `Setup`, serves one-time preparation in CI or scripts. It fires when Claude Code is launched with `--init-only`, or with `--init` or `--maintenance` in `-p` mode.

## The inner frame: the turn

A turn can end in three ways, and each way has its own event. `Stop` marks the ordinary ending, when Claude finishes responding. `StopFailure` marks a turn that ended because of an API error. `Interrupt` fires when an interrupt ends the turn of the main conversation.

## How a hook runs

The event decides when a hook runs, and the hook's `type` field decides how. Five types exist:

| `type` | What runs |
| :- | :- |
| `"command"` | A shell command; most hooks use this type |
| `"http"` | A POST of the event data to a URL |
| `"mcp_tool"` | A call to a tool on a configured MCP server |
| `"prompt"` | A single-turn LLM evaluation |
| `"agent"` | Multi-turn verification with tool access |

Agent hooks are experimental and may change.